Claude for Android is uninstalled from the device's screen. Hold down on the app until the menu options appear, click "App Info," and then select "Uninstall" from the next series of options. An active paid subscription is not automatically canceled by these steps, so anyone who wants to end a Pro, Max, or Ultra subscription has to cancel it separately.